**Rules for the `description:` field**

The `description:` field in a Claude Code agent's YAML frontmatter follows three rules under the triggering guide of the plugin-dev plugin's agent-development skill. First, it is a single line of flat prose within the YAML scalar. Second, it names 2-4 trigger scenarios as noun phrases. Third, it ends with a pointer to the body's "When to invoke" section. The guide's worked example meets all three:

```yaml
description: Use this agent when you need to review code. Typical triggers include user-requested review after a feature lands, proactive review of freshly-written code, and a pre-PR sanity check. See "When to invoke" in the agent body for worked scenarios.
```